**Piloting Claude in a single channel without copying the workspace's model**

A team wants Claude active in one Slack channel of a workspace that has Claude turned off. Update Slack Channel needs only this:

```json
{"settings": {"enabled": true}}
```

If the channel stores no `model`, it goes on using the one its workspace sets, so there is nothing to copy over. This works because the Claude Tag API (beta, Claude Enterprise only) inherits each setting on its own.